**Where a Unity app fetches its Video SDK token**

A Unity app using the Zoom Video SDK needs a URL from which to fetch its token. According to the Unity reference in the partner-built Zoom Plugin for Claude (GitHub repository anthropics/knowledge-work-plugins), developers take that URL from their own backend deployment config, and setting it is required. The environment variable for this token fetch URL is `VIDEO_SDK_TOKEN_ENDPOINT`.